**The shared core of the merchant agent**

Anthropic's GitHub repository anthropics/commerce-agents contains two commerce agents built on Claude. One is a shopping agent for customers, and the other is a merchant agent that a business's staff use to run the back office. Each agent is defined once and runs on three paths: the Messages API, the Claude Agent SDK and Managed Agents. For the merchant agent, everything those three paths agree on lives in the directory `merchant-agent/core`, which is the Python package `merchant_agent`.

The turn loops are kept outside the core. They sit in two sibling directories, `runtime-messages-api/` and `runtime-agent-sdk/`, while the server for the hosted path is in a third sibling, `managed-agents/`.

Most of the core is used without modification. A deployment has two jobs: it implements the `MerchantBackend` interface and it constructs a `MerchantAgentConfig`. The rest of the package is consumed as is.

Two modules show what the paths hold in common. The first, `prompt.py`, divides the prompt into two parts. `build_static_system` produces the part that is cached, and `build_dynamic_context` produces the part that is fenced and built for each request. The second, `executor.py`, defines `MerchantToolExecutor`, which has one handler per tool over the shared frame. That class is subclassed and passed on as `executor_class`. The same module also holds `build_memory`.

The package has its own test directory, which is run with this command:

```bash
pytest merchant-agent/core/tests
```